**The endpoint I'm evaluating relays Claude's stream, and `usage` and `stop_reason` never come through. What's the least invasive fix?**

Add the missing fields to the final event that your endpoint emits. When the entry point is a streaming proxy or wrapper that doesn't surface `model`, `usage` or `stop_reason`, a small additive change to that last event is the recommended approach: it keeps what it already sends and gains whichever of the three fields are absent. Check `model` as well, even though you only noticed the other two.

The eval runner, the script that sends each test case through the endpoint, can then record all three values per case. The report depends on them, since it can't derive cost or flag truncated outputs without those fields.